Pino, winston, bunyan, consola, signale and @std/log are all among the libraries that can serve as a custom logger for the Anthropic TypeScript SDK, which supports most logging libraries. They don't all show the same detail. Whether headers and bodies are visible depends on the logger: some, pino for one, print only the message text. If a particular logger doesn't work with the SDK, Anthropic asks that you open an issue.